Every time a dispatcher at a snow-plowing company clicks "Suggest route," the screen freezes for an uncomfortable stretch. The feature calls the Claude API, and the developer who maintains it has scattered timers through the code. She has a list of ideas for speeding it up but worries that each one could produce worse routes.

The Claude API skill has a command for this job. She runs it in Claude Code:

```
/claude-api latency-optimize
```

The command measures where the application waits for the Claude API, and it tests changes that shorten the wait without lowering output quality. Those two tasks match her two problems: finding the delay and removing it safely. Anthropic recommends first engineering a prompt that works well without model or prompt constraints and only then reducing latency, so she should settle the routing prompt before running the command.